**A first pass through a privilege log**

Obvious calls plus flags for attorney review are what Claude for Legal returns from its first-pass review of a privilege log. A user requests that pass with `/litigation-legal:privilege-log-review`, and the agent that carries it out is named the Privilege Log Reviewer. Anthropic includes it in the `litigation-legal` plugin of the anthropics/claude-for-legal repository on GitHub.